The `deadline-mapper` / Orchestrator tier is the middle of three isolated tiers in the `docket-watcher` managed-agent template from Anthropic's anthropics/claude-for-legal repository. It does not touch court filings and sees structured JSON only. The README's table lists this tier with the `Read`, `Grep`, `Glob` and `Agent` tools and a read-only gdrive connector for jurisdiction config. The README also states that `deadline-mapper` itself has no MCP and no web access, and that it applies rules the deploying team has configured.